**Getting the token needed to remove a service account from a workspace**

Before removing a service account from a workspace through the Claude API, a caller needs an OAuth access token scoped to `org:admin`, since Admin API keys are rejected for that operation (Delete Service Account Workspace Member). Two routes supply the token. One is a workload identity federation rule, where workload identity federation is abbreviated WIF. The other is logging in with the scope requested, by running `ant auth login --scope org:admin`.